**Writing a wrapper library for the Claude API. How many pagination styles do I need to support?**

Two. Both are cursor schemes, meaning each response hands you a marker for requesting the adjacent page.

| Scheme | Query parameters | Response fields | Used by |
| --- | --- | --- | --- |
| Page cursor | `page` | `next_page` | Many list endpoints |
| ID cursor | `after_id`, `before_id` | `has_more`, `first_id`, `last_id` | Message Batches API, Models API, several Admin API endpoints |

Only several Admin API endpoints use the ID style, so don't assign a scheme to that whole API at once. Record the scheme per endpoint in your wrapper, and take the exact pagination fields from that endpoint's reference page.